A small team making a meeting-notes app deployed Anthropic's Terraform file to create the Amazon S3 bucket and roles for its Claude workspace. Later, a colleague suggests consolidating onto a KMS key the team already manages, and a developer goes hunting for a supported setting that swaps the key.

No supported way exists. For Amazon S3 customer-owned storage under Enterprise Frontier Safeguards (beta on Claude Platform), both Anthropic's CloudFormation template and its Terraform file set the IAM roles up for one encryption key, and neither has a supported way to use another.

The key-change procedure, which deletes the External Storage registration, updates roles and key policy, and then registers and activates again, is for IAM roles created with your own tooling. Changing the default key on the bucket alone doesn't work around this: if it changes after activation and no workspace uses the bucket yet, Anthropic refuses the attach.